**A new helper does not start at 0s**

When a clock belongs to the whole agent team, a helper spawned partway through a task reads the time already spent on its very first turn. A recorded run showed this: four helper agents created four seconds in all opened with `[elapsed 4s]`, while only the lead agent had opened with `[elapsed 0s]`. That run was the smoke test, a single wiring check under latency pressure, in the Claude Cookbook's Python notebook "Multi-agent teams under latency pressure and budgets", published on September 18, 2026.